A freelance consultant is handing a finished agent over to her client. The client asks for a note that separates the general tool defaults from the settings listed for individual tools.

The Anthropic Terraform provider, which is public beta software, already makes this split. Its `anthropic_beta_bedrock_agent` data source reads a Managed Agents agent on Amazon Bedrock, and `tools.agent_toolset_20260401` has two read-only attributes. The first, `configs`, is a list of per-tool configurations for agent tools such as `bash` and `read`. The second, `default_config`, is the resolved default configuration for agent tools. She can give each one its own heading in the note. The output below returns the toolset attribute of each `tools` entry, where both are found.

```hcl
data "anthropic_beta_bedrock_agent" "client" {
  agent_id = var.agent_id
}

output "agent_toolsets" {
  value = [for t in data.anthropic_beta_bedrock_agent.client.tools : t.agent_toolset_20260401]
}
```